**Code exchange timed out, I retried, got `invalid_grant`. Now what?**

Find out whether the customer is linked before doing anything else. With Linked billing, in beta for Claude Platform OAuth apps, that error on a retry can mean the first exchange reached `auth.claude.com` and used the code. In the Claude Console, your app's **Overview** tab lists linked organizations' connections under **Linked customers**, and Admin members see **Linked** on the User profiles page. If the customer isn't linked, restart the flow from the pushed authorization request, the step that begins the approval. If they are linked, recovery depends on which scopes you requested.